**Questions an Organization Administrator Might Ask About the Claude Beta API**

*Can a request to set up a Slack channel for Claude Tag be sent twice?*
Yes. `POST /v1/organizations/claude_tag/slack_channels` sets the channel up and returns it with its identifier. When the channel is already set up, whether that happened in claude.ai, through Claude's first use in the channel, or through a previous request, the endpoint returns the existing channel.

*Why would that request return 404?*
Claude's Slack app confirms three things with Slack before setting a channel up: that the channel belongs to the workspace, that it is not archived, and that the app can see it. Failing the confirmation results in a 404.

*What happens to the old signing secret when a webhook endpoint gets a new one?*
It stops working at once. `POST /v1/organizations/webhooks/{webhook_endpoint_id}/regenerate_signing_secret` replaces the organization webhook endpoint's secret, and that response is the only place the new secret is returned.

*Which Claude Code managed settings reach a member outside every ordered group?*
In `rbac_groups` mode, a member who is in none of the RBAC (role-based access control) Groups listed in `rbac_group_order` receives the default Claude Code managed settings.

*How are those defaults read, changed or cleared?*
Both operations use one path:

```
GET  /v1/organizations/claude_code/managed_settings/rbac_group_default
POST /v1/organizations/claude_code/managed_settings/rbac_group_default
```

`GET` retrieves the defaults. `POST` sets or replaces them, or clears them when given `null`.